**Is `/v1/messages` always billable to a customer, and what if I need an endpoint that isn't?**

There's one exception: a Messages API request that uses billable code execution can't bill a linked customer, and the API refuses it with a 400. Otherwise, in the Linked billing beta, `/v1/messages` can charge the customer's Claude organization, as can OpenAI SDK compatibility at `/v1/chat/completions`. Message Batches and Claude Managed Agents can't bill a customer. Send those requests as ones that you pay for, unless Anthropic has limited your organization to billing customers, in which case you can't use them. To ask for another endpoint, contact Anthropic support.